# Side by side: `multiagent_20261001` and `coordinator` during an agent update

The `multiagent` field of an agent in Claude Managed Agents (beta, header `managed-agents-2026-04-01`) controls how it hands work to other agents. Before editing it, compare two values: the type of the block already stored and the type in your request.

| Stored type | Type in the update | How it applies | A setting you omit |
| --- | --- | --- | --- |
| `multiagent_20261001` | `multiagent_20261001` | Merged into the stored block | Keeps its stored value |
| `multiagent_20261001` | `coordinator` | Replaces the whole block | Takes its default |
| `coordinator` | `multiagent_20261001` | Replaces the whole block | Takes its default |
| `coordinator` | `coordinator` | Replaces the whole block | Takes its default |

Only the first row merges, and the merge reaches one level down: omitted settings inside `subagents` or `workflows` are kept just like those at the top of the block. A `predefined_agents` list or a setting with a new `type` still replaces what was stored. In the other three rows, the request must spell out every non-default setting you want.

Omitting a setting and nulling it are separate actions, and the position of the null decides its reach:

| Where the null goes | Result |
| --- | --- |
| The field itself: `"multiagent": null` (Python: `multiagent=None`) | The entire block is cleared |
| One setting inside the block | That setting alone returns to its default |

The second row has a consequence that looks backward. In a `multiagent_20261001` block, dynamic workflows are on by default, so `"workflows": null` enables them and is never a way to disable them.

Amazon Bedrock differs in some agent behavior.